Comparing platforms for a document-reading workload turns up the same status each time, since PDF processing with Claude is stable wherever it is listed. No source note is attached on the Claude API, Claude Platform on AWS, or Claude Models on Google Cloud (Anthropic managed). Base64 data is the sole source kind on Amazon Bedrock, Amazon Bedrock (bedrock-runtime), and Claude Models on Google Cloud (Google managed). On Microsoft Foundry, a Hosted on Anthropic deployment is the precondition for Files API `file_id` references. The feature in all seven cases is called PDF support.